**413 and "ZlibError fetching" behind a proxy or gateway**

A 413 and the raw text "ZlibError fetching" were two failures addressed in Claude Code 2.1.332, released November 25, 2026. The 413 occurred in long conversations behind a proxy or gateway with a request size limit, where every message and `/compact` failed; recovery from that state was improved. "ZlibError fetching" appeared when a proxy or gateway cut or damaged a compressed response, and the turn was changed to end with an error in plain words instead.